**Two maintenance jobs, one memory**

Two jobs read the same entry in a Claude Managed Agents memory store (beta), and each prepares an edit. The slower job should not erase the faster job's work. It can send along the content hash it saw when reading, and the update is then applied only if the store still has that hash. The Python SDK passes this guard in the `precondition` parameter of `memories.update()`; here `store` is the store and `mem` is an earlier handle on the memory:

```python
current = client.beta.memory_stores.memories.retrieve(
    mem.id,
    memory_store_id=store.id,
)
client.beta.memory_stores.memories.update(
    memory_id=current.id,
    memory_store_id=store.id,
    content="Run the linter before every commit.",
    precondition={"type": "content_sha256", "content_sha256": current.content_sha256},
)
```